Ninety days is the shortest time that can separate an MCP feature becoming Deprecated from its earliest removal. The Model Context Protocol normally requires at least twelve months, and it permits going below that when the feature has a vulnerability that cannot be mitigated in place and that has a published security advisory or documented exploitation in the wild. SEP-2596, the feature lifecycle policy created 2026-04-17, calls this path expedited removal.